**Usage page in Settings (Claude Desktop custom deployments)**

The Usage page was added to Settings in Claude Desktop v1.24012.0, dated 2026-07-21, as one of that release's changes for third-party (3P) deployments. It was made for custom deployments and showed token usage across three parts of the app: Chat, Cowork and Code.